**The benefit claimed by the single-agent-loop-kit's merge step**

The merge step of Anthropic's single-agent-loop-kit (`skill/steps/02-merge.md`) states its benefit in one sentence: "Merging removes a handoff, and with it the summary that gets lost in the handoff." A handoff here is the point where work passes from one subagent to another. The step is meant for pairs that chain on each other's output, read the same data, or run together in most traces.